**Q: We measured token counts for all our prompts on Claude Sonnet 4.6. The text isn't changing, so those counts should carry over to Sonnet 5, shouldn't they?**

They won't carry over. Claude Sonnet 5 uses a new tokenizer, the component that splits text into tokens, and it produces about 30% more tokens for the same text. Anthropic notes this for anyone migrating from Claude Sonnet 4.6.

As a rough illustration, text that you measured at 100,000 tokens would come to about 130,000 tokens on Sonnet 5. The 30% figure is approximate, so treat that as an estimate. Because Sonnet 5's pricing, its 1M token context window, and its 128K maximum output are all expressed in tokens, your old counts would understate usage.